**Final cleanup on the scoring cases: harmless?**

*I've been careful for six rounds. A few of the cases that I score my Claude app on still fail, and I could patch them quickly. Surely that's fine at the very end?*

It is still tuning on the cases you score on, and that is how you fool yourself in eval hill-climbing. The workflow (`/claude-api hillclimb`) improves a Claude-powered app against a fixed eval, and avoiding this mistake is one of the disciplines it depends on. Once you shape edits around a case, a gain on that case is part of the process and no longer the result. The result is the test-set change versus the starting point, so leave the cases you score on out of your tuning.